**My plan was to have a Rust service create and delete my organization's API keys through the Anthropic SDK. Which methods do that?**

Neither operation is available there. In the Anthropic Rust SDK (anthropic-sdk-rust), the beta group `client.beta().organization().api_keys()` has no create method and no delete method. It lets you read, update and list keys:

| Method | Endpoint | Returns |
| --- | --- | --- |
| `retrieve(ApiKeyRetrieveParams)` | `GET /v1/organizations/api_keys/{api_key_id}` | `BetaApiKey` |
| `update(ApiKeyUpdateParams)` | `POST /v1/organizations/api_keys/{api_key_id}` | `BetaApiKey` |
| `list(ApiKeyListParams)` | `GET /v1/organizations/api_keys` | `Page<BetaApiKey>` |

The return column shows what awaiting each call produces. Don't confuse this group with `client.beta().organization().external_keys()`, which does have `create` and `delete` but manages external keys, a separate resource with its own `BetaExternalKey` type.